Bundling with a bestseller, discounting to test demand, and pausing until the holidays are three ways to handle a product category that brings in little revenue. A sample brief for a vintage clothing shop lists all three for its hats, with the discount set at 20% off and leather jackets as the bundle partner. For a category in decline, accessories in this case, it suggests either bundling or waiting until Q4. These options come from the retail boutique example in the content-strategy skill of Anthropic's Small Business plugin.